**Submitting many prompts in one call from TypeScript**

*First project with Claude! I have product descriptions to translate and heard about batch processing. Where is it in the Anthropic TypeScript SDK, and how do I label each request?*

Look under the `client.messages.batches` namespace. Its `create()` method takes a `requests` array, and every object in it has two parts: `custom_id`, an identifier for that request, and `params`, which are exactly the same as in a standard Messages API request (`model`, `max_tokens`, `messages` and so on).

```typescript
const client = new Anthropic();

const batch = await client.messages.batches.create({
  requests: [
    {
      custom_id: "product-1",
      params: {
        model: "claude-opus-5-6",
        max_tokens: 1024,
        messages: [{ role: "user", content: "Translate to French: Oak desk" }]
      }
    },
    {
      custom_id: "product-2",
      params: {
        model: "claude-opus-5-6",
        max_tokens: 1024,
        messages: [{ role: "user", content: "Translate to French: Wool rug" }]
      }
    }
  ]
});
```